**Getting a tool connection back after the laptop dozed**

Gareth, a backend developer, stepped away for coffee while an interactive Claude Code session was connecting to his issue-tracker MCP server. The laptop slept, and the session now says the connection timed out because `Your computer went to sleep or its clock changed while connecting.` He is about to pick through the server's configuration for a mistake.

Reconnecting comes first. Inside the session he does the following, keeping the computer awake until the attempt finishes:

1. Run `/mcp`.
2. Select the server.
3. Select **Reconnect**.

If the server connects, Gareth has nothing to fix. If it fails with a different message, he moves on to the general checks for an MCP server that doesn't connect. If the same message returns although the computer stayed awake and nothing changed its clock, he should report the error.